REVIEW.md for anthropics/anthropic-sdk-java names three Important findings about how a change is scoped and verified. One is a behavior change that still applies with the pull request's feature switched off. Another is a behavior change with no test that fails before it and passes after. The third is a fix made to one copy of logic that exists more than once in the code.